# Questions and answers: failures the Anthropic Ruby SDK handles before raising

*Does every error response from the Claude API raise immediately?*

No. The `anthropic` gem raises `APIStatusError`, its class for error answers from the service, only after the retry policy is done. Responses with status 408, 409, 429 or 5xx are retried first, as is whatever the `x-should-retry` header calls for.

*What about a failure that never produced a status?*

That is a transport failure, represented by `APIConnectionError`, with `APITimeoutError` as a subclass. The client counts it as retryable. It shares the `APIError` parent (`url`/`status`/`headers`/`body`) with `APIStatusError`.

*Can middleware ask for a retry?*

Yes. Middleware opts a failure into the retry loop by raising `RetryableError` or by wrapping it anywhere in the exception's `cause` chain.

*How does an error in the middle of a stream surface?*

An `error` event inside an otherwise successful stream is passed to `APIStatusError.for`, the factory that builds status errors, using the response that is already open. Callers should look at `type` there, because it says more than `status`.

*If a tool raises inside the tool runner, does the SDK treat it as its own failure?*

It does not. The tool runner converts the exception into a `tool_result` marked `is_error: true` for the model. This is one of the cases deliberately kept outside the `Anthropic::Errors::Error` family.